The Zoom plugin is a partner-built Claude plugin kept in Anthropic's knowledge-work-plugins GitHub repository, under `partner-built/zoom-plugin`. It helps with planning, building and debugging Zoom integrations. Among its skills is rest-api, whose references folder holds `contact-center.md`. That file describes itself as the authoritative endpoint inventory for the Zoom Contact Center API, and it mirrors Zoom's official API Hub OpenAPI document for the Contact Center product area.